Hoping to make SPIRE's identity tokens last longer, an engineer on a legal-news digest service raises a lifetime number in the team's Anthropic setup. The tokens from SPIRE keep expiring on the same schedule as before.

Two different tokens are involved in Workload Identity Federation. The workload presents a JWT-SVID, the signed token SPIRE issues, and Anthropic's token exchange returns an access token for the Claude API. The federation rule's field governs only the second one:

```json
"token_lifetime_seconds": 600
```

This value is the lifetime of the Anthropic access token, and the Anthropic SDK refreshes that token automatically. The JWT-SVID's lifetime is set in SPIRE with `default_jwt_svid_ttl` or an override on a registration entry; SPIRE's default is 5 minutes. It must stay at or below the federation issuer's configured maximum, 1 hour by default, or the exchange rejects the token.